Instant Website by WeInc, a plugin in the Claude marketplace, starts from the user's own description of their business. The user tells Claude what the business does, and Claude writes the words for the site from what was said. According to WeInc's listing, the site itself is then made in about a second. The tool that makes the site is named `instant_website`.